**Worked example: putting a page online with the Nimbus Land plugin**

Suppose a developer working in Claude Code has finished a page and wants it online. The developer has the Nimbus Land plugin, which is listed on the Claude marketplace. What follows traces the request as the plugin's listing describes it.

The developer says to Claude:

> "Deploy this to Nimbus Land"

Two parts of the plugin work as a pair in handling that request. One is the Nimbus Land connector. The other is a skill, which tells Claude how the connector is to be used.

By the listing's account, Claude responds by putting the page online. Because this developer is in Claude Code, the plugin's third part also applies: a card that shows each deploy, meaning each time work is put online, as it happens.

Once the page is online, the listing says that Claude takes three further steps with it: checking, debugging and configuring.

Had the developer been holding an artifact or a project instead of a page, the same sentence would have served. The Nimbus Land listing names all three (artifact, page and project) as things that Claude puts online and then checks, debugs and configures.